**Three cultural tasks after the CEO starts building**

Changing how people work, shifting how each leader sees their own job, and setting up measurements to track progress are the three tasks that follow a CEO's first step of becoming a builder. Wain Kellum, who runs the digital asset management company Canto and moved it toward agents on Claude, grouped these together as cultural work when advising other CEOs in a "Voice of the CEO" interview with Anthropic. He also said that this effort has no finish point.